A Python maintainer is writing typed models for health records and wants one field pinned so that a patient record always declares itself a patient record. Her first draft reached for `const=True`.

For Pydantic v2 models of FHIR resources, the fhir-developer-skill in Anthropic's anthropics/healthcare repository says to use `Literal`, not `const=True`. Its example model is:

```python
from typing import Literal
from pydantic import BaseModel

class Patient(BaseModel):
    resourceType: Literal["Patient"] = "Patient"
    id: str | None = None
    gender: Literal["male", "female", "other", "unknown"] | None = None
```

`Literal` does two jobs here. With a single value, it fixes `resourceType` to "Patient", which is also the default. With four values, it limits `gender` to the Patient.gender value set, the list of allowed values for that field. Both `id` and `gender` default to `None`, which matches the skill's table, where Patient has no required fields in FHIR R4.